A newsletter writer noticed that two betting platforms seemed to be asking the same question about an upcoming policy decision. He wanted to show readers whether traders on each site agreed, but lining the two listings up by hand looked tedious.

Lukka Prediction Markets Data MCP, available for Claude, addresses this by normalizing venues behind a single interface. Several venues are covered, including Kalshi and Polymarket. Since the data from each platform arrives through that one interface, a question that appears on two platforms can be compared side by side. The writer would ask Claude about the policy question, get the structured results for both listings from the Lukka connector, and set the prices against each other. Comparing implied probabilities across venues is one of the typical uses that Lukka's listing names.